**`tools` and `mcp_servers` on the `Agent` class**

The `Agent` class in the anthropics/claude-quickstarts `agents` project accepts two kinds of tools in a single agent. Local tools are passed in the `tools` list, for example `ThinkTool`, which is imported from `agents.tools.think`. MCP servers, which supply MCP server tools, are passed separately in the `mcp_servers` list.

```python
from agents.agent import Agent
from agents.tools.think import ThinkTool

agent = Agent(
    name="MyAgent",
    system="You are a helpful assistant.",
    tools=[ThinkTool()],  # Local tools
    mcp_servers=[
        {
            "type": "stdio",
            "command": "python",
            "args": ["-m", "mcp_server"],
        },
    ]
)
```